A medical monitor is helping with a trial in which liver harm is a formally tested outcome, and she wants to know whether a short summary of side-effect data is enough for the protocol. Section 9.4.4, Safety Analyses, of the FDA clinical protocol template in the anthropics/healthcare clinical-trial-protocol skill from Anthropic asks for more in her case.

The general request is to describe how safety endpoints will be analyzed, for example as summary statistics during treatment and/or as change scores from baseline, such as shift tables. If the study evaluates a formal safety endpoint, all the factors required in Section 9.4.2, Analysis of the Primary Efficacy Endpoint(s), should be included as well. Those factors cover the measurement's definition, its scale, the statistical procedure and covariates, presentation of results, assumption checks, analysis populations, missing data and any Type I error adjustment.